**Accuracy checks in the journal-entry skill's review checklist**

The review checklist in the `journal-entry` skill of Anthropic's finance plugin is run before an entry is finalized. Among its items: debits equal credits, the accounting period is correct, and account codes are valid and map to the right general ledger (GL) accounts. It also confirms that amounts are calculated correctly with supporting detail, that department or cost center coding is correct, and that the memo or description is "clear and specific enough for audit".